# How to render participant video with the Zoom Video SDK for Web

These steps follow the video-sdk/web skill of the Zoom plugin in Anthropic's knowledge-work-plugins repository. In the code, `client` is the SDK client and `stream` is the media stream obtained from it after joining.

**1. Pick the current method.** Use `stream.attachVideo()`, because `renderVideo()` is deprecated. It hands back a VideoPlayer element that you append to the page yourself. Import `VideoQuality` from `@zoom/videosdk` for its second argument.

**2. React when another participant's video changes.** Rendering is event-driven, and the skill says an app must listen for events to show participant videos properly. The `peer-video-state-change` payload carries `action` and `userId`. Attach on `'Start'` and detach on `'Stop'`.

```javascript
client.on('peer-video-state-change', async (payload) => {
  const { action, userId } = payload;
  if (action === 'Start') {
    const element = await stream.attachVideo(userId, VideoQuality.Video_360P);
    container.appendChild(element);
  } else if (action === 'Stop') {
    await stream.detachVideo(userId);
  }
});
```

**3. Track arrivals and departures.** On `user-added`, fetch the participant list and render video for users whose `bVideoOn === true`. On `user-removed`, clean up the video of the person who left.

```javascript
client.on('user-added', (payload) => {
  const users = client.getAllUser();
  // Render videos for users with bVideoOn === true
});

client.on('user-removed', (payload) => {
  stream.detachVideo(payload[0].userId);
});
```

**4. Catch up with people already in the session.** If you join mid-session, the videos of existing participants do not render automatically. Wait 500 ms after joining, then attach the video of every user whose video is on, skipping your own user ID.

```javascript
const renderExistingVideos = async () => {
  await new Promise(resolve => setTimeout(resolve, 500));
  const users = client.getAllUser();
  const currentUserId = client.getCurrentUserInfo().userId;
  for (const user of users) {
    if (user.bVideoOn && user.userId !== currentUserId) {
      const element = await stream.attachVideo(user.userId, VideoQuality.Video_360P);
      document.getElementById(`video-${user.userId}`).appendChild(element);
    }
  }
};
```